**After a planning call I usually paste my notes into Claude and talk through next steps. A colleague told me the Wrike plugin could turn that conversation into real tasks with owners and deadlines. Is she right?**

She is, going by the description in the Wrike plugin's Claude marketplace listing. It says that the plugin turns chats into projects, tasks and timelines that your team can see and execute. The same listing says that you can "Pull in meeting notes, assign owners, set due dates — all without switching tools." In your case, the notes from the planning call and the discussion that follows would be the starting material, and the owners and due dates could be set from Claude.